**Pull request following in Cowork project threads**

A thread in a Cowork project follows the pull requests that it opened. Threads exist when an organization deploys Claude Desktop with its own model provider and has turned on the project coordinator, and following also requires the organization to have set up the GitHub connector. When a reviewer comments, a check fails, or the pull request is merged or closed, Claude goes on with the work in that same thread, as long as Claude Desktop is open. If the thread's permission mode lets it, Claude can push changes without asking the user first.